Mei-Ling owns a yoga studio and reads her growth report on her phone between classes. Two things could go wrong when a linked tool fails: an error message could break up the report halfway through, or a part of it could vanish so that she never learns it was missing.

The growth-pulse skill in Anthropic's Small Business plugin forbids both. Its output template tells Claude: "Never surface a connector error mid-brief, and never let a missing source silently remove a section without a word." A connector is the link between Claude and a business tool, and the brief is the one-page report. Instead of an error in the middle, the template has Claude name each unavailable data source once, at the bottom, along with what would fix it.